Claude Fable 5.2 can be reached through six platforms. The first is the Claude API. Two carry Amazon or AWS in their names: Amazon Bedrock (bedrock-runtime) and Claude Platform on AWS. Two more are versions of Claude Models on Google Cloud, one Google managed and one Anthropic managed. Microsoft Foundry completes the list of places where Claude Fable 5.2 is offered.